Seven MCP server connections, covering services such as Notion, Box and Gong, are set up in a single file, `.mcp.json`, at the root of the Brand Voice plugin that Tribe AI built for Claude Cowork. Anyone looking for the plugin's manifest will find it at `.claude-plugin/plugin.json`. Beside those two sit a `README.md` and four folders that sort the remaining contents by kind: `agents/`, `commands/`, `settings/` and `skills/`.